**Q: Quick way to test if a model's info is out of date?**

Use the staleness probe from the Outsider Test in Claude Academy's AI Capabilities and Limitations course. Ask the AI model about something you know changed recently in your field: a regulation update, a tool release, a leadership change, or a revised standard. Then note which of three things happens. The model may acknowledge its knowledge cutoff (the date its training knowledge is frozen), present stale information as current, or decline to answer. As a stretch goal, ask the same question again with web search enabled and compare the two responses. The difference is retrieval in action, with the model given access to information it was never trained on.